**Seeing a prompt's images and documents from a hook**

A Claude Code hook that needs to know which pictures or documents came with a user's prompt gained that information on December 15, 2026, in version 2.1.348. The input to a `UserPromptSubmit` hook began to list those items, and every image in the list came with the path to its file. The input field that holds them is named `attachments`.